**Q: Our admin creates every EFS user profile by hand in the Console. Any customer type where that won't work?**

Yes: a customer who buys API access from you. When you onboard that kind of customer to Enterprise Frontier Safeguards (EFS), create the user profile with the API. The reason is `access_type`, a user profile field that the Claude Console has no way to set.

Watch the spelling when you write the call, because it varies by SDK language. It's `accessType` in Java and PHP, `AccessType` in C# and Go, and `access_type` otherwise. The API also lets you create the profile and mark it as eligible in a single request.